Marisol wants to test whether Claude can answer questions from her museum's visitor handbook, and she does not want to set up database infrastructure for a weekend experiment. Retrieval augmented generation (RAG) fits the goal: it finds relevant passages in her own documents and hands them to Claude. The passages are found through a vector database, which stores embeddings, the numeric representations of text.

The Claude Cookbook RAG guide (published July 2, 2024) runs its example on an in-memory vector database, a custom Python class named `VectorDB` that holds embeddings and metadata in lists. Once the class is defined, it takes two lines to use:

```python
db = VectorDB("anthropic_docs")
db.load_data(anthropic_docs)
```

Marisol can substitute her own name and chunk records. The guide adds a caveat that matters if the museum launches the tool: a production application may want a hosted vector database solution instead.